**Q: I administer the gateway for our Claude Code deployment. What did 2.1.232 change about config validation at boot?**

Claude Code 2.1.232 made two gateway changes. First, the `desktop:` overlay began accepting every released Desktop setting, where it had previously taken 11 hand-listed keys. The overlay is validated at boot against Desktop's own schema, and unknown or invalid keys fail boot.

Second, some bad values that used to pass silently became boot failures. These are empty entries in `managed.policies[].match.groups` or `admin.admin_groups`, and malformed `email_domain` values, meaning ones that are empty or contain `@`, whitespace or commas. Before the change, such values silently matched no one or granted admin access.